Key spelling matters when a PHP loop raises the token limit to retry a truncated Claude API response. The beta tool runner in the PHP SDK uses camelCase keys that mirror the named parameters of `$client->beta->messages->toolRunner(...)`, so the limit is `maxTokens` both when reading and when writing. A retry throws away the cut-off message and resends with a doubled limit, stopping at a ceiling such as 8192. For an existing `$runner`, the value is read through `getParams()` and written through `setMessagesParams()`.

```php
use Anthropic\Beta\Messages\BetaStopReason;

$maxTokenCeiling = 8192;

foreach ($runner as $message) {
    if ($message->stopReason === BetaStopReason::MAX_TOKENS->value) {
        $current = $runner->getParams()['maxTokens'];

        if ($current >= $maxTokenCeiling) {
            break; // accept the truncated response
        }

        $doubled = min($current * 2, $maxTokenCeiling);
        $runner->setMessagesParams(['maxTokens' => $doubled]);
    }
}
```